Claude Cowork is a desktop application from Anthropic that runs in the Claude desktop app. In it, Claude works across local files and connected systems to complete multi-step document projects. Anthropic's Claude Science product guide names Benchling, Veeva, Microsoft 365 and PubMed as such connected systems. For life sciences organizations, the guide lists the primary users of Claude Cowork as medical writing, clinical operations, regulatory and medical affairs teams.